**How to adapt Zoom Virtual Agent sample code, following the Zoom plugin's guidance**

These steps apply the "Versioning and Drift" reference from the virtual-agent skill of the partner-built Zoom plugin for Claude (`anthropics/knowledge-work-plugins`) to an integration that starts from Zoom's samples.

1. **Take semantics from the current docs.** The skill advises that integration code follow what the current docs mean, while mapping the legacy symbol names that appear in the samples. When a sample uses an older identifier such as `ZMLiveSDKWebviewController`, treat it as a legacy name to be mapped.

2. **Centralize the bridge constants.** Keep them together so that a renamed command or event is an isolated change. The skill lists this as part of its stability strategy.

3. **Gate the SDK calls.** The same strategy recommends wrapping SDK calls behind readiness gates, meaning checks for readiness that stand in front of the calls.

4. **Choose a preferred way to launch URLs.** In contrast to the deprecated `openURL` command payload, the skill prefers three patterns. One is a DOM anchor link carrying this attribute:

```html
target="_blank"
```

Another is this call, in a JavaScript context:

```js
window.open()
```

The third is native URL interception in WebView delegates.

Steps 1 and 4 deal with what the samples have carried forward from earlier naming and earlier patterns. Steps 2 and 3 concern how the new integration code is structured.